**The containers run, but the link never comes up**

Sofia, a network engineer at a hotel group, has started the containers that should let Claude use internal booking tools. Nothing connects, and one log line complains about a buffer.

In MCP Tunnels (private beta), which links Claude to MCP servers in a private network, Cloudflare's tunnel agent cloudflared opens an outbound-only connection to Cloudflare's edge. When the tunnel does not connect, its logs are the place to look. The common causes are an invalid tunnel token or a firewall blocking outbound port 7844 TCP/UDP to Cloudflare's edge. Sofia verifies outbound connectivity to Cloudflare's IP ranges, `198.41.192.0/19` and `2606:4700:a0::/44`. No inbound ports need opening.

The buffer line, "failed to sufficiently increase receive buffer size", is a QUIC transport tuning issue that cloudflared may log. The quic-go UDP buffer documentation explains how to adjust it.